**My MCP server returns `cursor: null` for one of its event types. Is that a bug? I thought every event stream could be replayed after a disconnect.**

It isn't a bug. Replay in the MCP Events extension (`io.modelcontextprotocol/events`, in Beta) is optional, and the choice is made per event type. A cursor is the server's opaque marker for a position in the stream. When an event type has no addressable history, there is no position to point at, so the server returns `cursor: null`.

For that event type, your client always starts from now, whether it is subscribing for the first time or coming back after a restart. Whatever happened while it was away can't be recovered, and the client has to accept that gap.